**The `Chat` entry in Claude Code's `keybindings.json`**

The entry whose `context` field is `Chat` is where `Ctrl+J` gets unbound for the prompt box of the Claude Code VS Code extension, version 2.1.309 or later. This is a whole `~/.claude/keybindings.json` file that does it:

```json
{
  "bindings": [
    {
      "context": "Chat",
      "bindings": {
        "ctrl+j": null
      }
    }
  ]
}
```

An existing file only needs the `"ctrl+j": null` line added to the `bindings` object inside its `Chat` entry. A file without a `Chat` entry needs one added. Run **Developer: Reload Window** afterward.